A product manager's wish list for a data-center mapping tool reads: upload rack photos and network sketches, attach a huge inventory export, and get back both a written assessment and a redrawn picture. The developer, whose organization is verified for Claude Mythos 5.1, has to mark what the model covers.

Claude Mythos 5.1 accepts text and images as input, so the photos, sketches and export text all qualify. Its context window is 1M tokens, roughly 555k words on the current tokenizer. Output is text only, which covers the written assessment and rules out the redrawn picture. On the synchronous Messages API, a reply can run up to 128K tokens.

June 2026 is both the model's training data cutoff and its reliable knowledge cutoff, the date through which its knowledge is most extensive and reliable. Details about hardware released later belong in the prompt.